**The guard against removing an active Claude Tag channel**

So that a Slack channel in use is not removed from Claude Tag by mistake, Anthropic's beta API requires `enabled` to be set to `false` on the channel before removal. What counts is the resolved value, as returned by a read with `include_inherited=true`, which takes the settings levels above the channel into account. As long as that value is `true`, Remove Slack Channel answers with 400, and `error.details.error_code` holds `slack_channel_enabled`.